Catching a wrongly registered brand early matters in QuickDesign's Spy Brands ad library because no `spy remove` command exists yet. A mistake is possible whenever the Facebook page was located by web search, as the BFF, QuickDesign's backend, never checks that the page is really that brand's. For this reason the QuickDesign skill gives Claude a verification step after `quickdesign spy add`: display the registered page name, ID, slug, category and first ad titles before doing anything else, and raise any obvious mismatch at once.